**How often an agent view row summary refreshes**

The row summary in Claude Code's agent view (`claude agents`, research preview) is the one-line description of a background session, and it changes in three ways. While the session is actively working, the row text updates at most once every 15 seconds, drawn from the session's own recent output with no model request. When a turn ends, the Haiku-class summary model writes a fresh summary. During a long turn, that model also rewrites the summary every few minutes so it doesn't become outdated.